The developer of a podcast show-notes generator changed `claude-fable-5-1` to `claude-fable-5-2`, saw no errors, and marked the ticket done. His dashboards still alert on last quarter's spending and response times, and the instructions are untouched.

Three steps remain in a migration from Claude Fable 5.1 to Claude Fable 5.2.

First, re-run the effort sweep, which means comparing effort levels on the product's own evals. The effort parameter controls how deeply the model thinks, and it has five levels with `high` as the default.

Second, re-baseline cost and latency. Claude Fable 5.2 costs $8 USD per million input tokens and $40 USD per million output tokens, against $10 and $50 on Claude Fable 5.1.

Third, review the system prompts, skills, and other instructions carried over. In Anthropic's testing, for example, lines asking for less thinking didn't stop Claude Fable 5.2 from thinking at `medium` effort and above.